The owner of a small travel agency types requests into Claude and gets uneven results. Some answers are exactly what he wanted, others miss the point, and he cannot tell what he did differently. He wants a methodical course in writing these requests.

Anthropic's Prompt Engineering Interactive Tutorial is meant for this. A prompt is the text given to the model, and the tutorial's stated intent is to provide "a comprehensive step-by-step understanding of how to engineer optimal prompts within Claude." It is the second of five courses in the anthropics/courses repository on GitHub, coming after Anthropic API fundamentals and before Real world prompting in the suggested order. He finds it in the repository's `prompt_engineering_interactive_tutorial` folder, where the course gives him many chances to practice writing and troubleshooting prompts himself.